**A tool call that hangs during a workflow run**

If a client loop following dynamic workflow runs in Claude Managed Agents (beta) has no confirmation handling, a call that needs approval stays paused indefinitely. The permission settings behind such pauses are `always_ask` and `auto` when it reaches no determination. Approving everything would unblock the calls but make `always_ask` behave as always allow, so an unattended client should deny them. To catch these calls, inspect `agent.tool_use`, `agent.mcp_tool_use` and `agent.custom_tool_use` events and respond to those whose `evaluated_permission` is `ask`.